# Runbook: pull Access Transparency events on Claude Platform on AWS

Use this procedure to list `anthropic_access` events, the Access Transparency records of Anthropic personnel viewing your data, from the Compliance API Activity Feed.

**1. Confirm the caller's permission.** No Compliance API key is involved on this platform. Your AWS credentials sign every request, and the IAM principal must have `aws-external-anthropic:ListComplianceActivities`.

**2. Build the request.** Replace `{region}` with the region of one of your workspaces, sign the request, and send it over HTTPS:

```http
GET /v1/compliance/activities?activity_types%5B%5D=anthropic_access
Host: aws-external-anthropic.{region}.api.aws
anthropic-version: 2023-06-01
```

The query string is optional and narrows the output to Access Transparency events. Leave `%5B%5D` exactly as written, since decoded brackets make the signature mismatch.

**3. Branch on the response.**

- *A list comes back, with or without entries.* The Compliance API is on. Allow up to 2 business days for an event to show up.
- *A 400 error says `Compliance API is not enabled for this organization`.* The Compliance API is off. Continue to step 4.

**4. Enable the Compliance API.** Open the Compliance page in the Claude Console at platform.claude.com/data-controls/compliance and turn on the **Compliance API** toggle. The IAM principal that does this needs a different action from the one in step 1: `aws-external-anthropic:UpdateComplianceSettings` on `Resource: "*"`. A principal with the `AnthropicFullAccess` policy already has that action.

**5. Retry.** Wait about 1 minute after changing the toggle, then repeat step 2.